Better automated reviews come from clear guidelines, so a repository's CLAUDE.md guideline files should be specific and should be updated as patterns emerge. Review agents understand the intent of a change more easily when the pull request includes context. The review itself can be made automatic by building it into the pull request workflow. These four practices are among the tips in the README for Anthropic's Code Review Plugin, the plugin that supplies the `/code-review` command.